**We run Claude Code through Amazon Bedrock. I assumed auto mode only works on the Anthropic API. True?**

That's mistaken. Auto mode, which replaces routine permission prompts with a classifier that reviews tool calls, is available to all users on every provider. That includes the Anthropic API, Claude Platform on AWS, Amazon Bedrock, Google Cloud's Agent Platform, Microsoft Foundry, and signed-in Claude apps gateway sessions.

If Claude Code still reports auto mode as unavailable for your account, the provider isn't the whole picture. Check the full auto mode requirements, which also cover which models are supported and an organization-level control that exists on Team and Enterprise plans.